**Worked example: what colleagues can still open after Priya leaves a Claude Team organization**

Priya will be removed from her company's Claude Team organization on Friday. She has four projects and a chat she shared. The outcomes below are the same on an Enterprise plan.

*"Brand guidelines," shared with the entire organization.* After Friday it appears under the "Team" tab. Remaining members can view or edit it, depending on their permissions.

*"Q3 launch," shared only with Marco and Lena.* Those two will find it under the "Shared with me" tab once Priya is gone.

*"Pricing drafts," set to private.* Left as it is, this project becomes inaccessible to every other member when Priya is removed. Marco is taking over the work, so Priya changes the permissions while she is still a member. She can either let everyone in the organization edit the project or invite specific users and grant them "Can edit" permissions. She invites Marco with "Can edit."

*"Research notes," created in the new version of projects (beta).* Projects in the beta version stay with the removed user's account, and other members can't open them. The project comes back if Priya's account is re-added.

*A chat snapshot shared with the organization.* Sharing doesn't preserve access to chats. Remaining members lose access to all of Priya's chats, shared snapshots included. When Lena opens the shared URL the following week, she sees: "Conversation not found. The requested conversation either doesn't exist or you don't have permission to access it."